A person with edit access to a file can alter or strip its Microsoft Purview label values before uploading it to claude.ai, so what Anthropic's Compliance API reports is whatever the file held at upload. Parsers in this Claude Enterprise beta should also expect sparse entries in `purview_sensitivity_labels.labels`: nearly any field may be missing or set to `null`. The one field present on each entry is the label's GUID, which is named `label_id`.